**How an agent's memory edits get back to the store from your own sandbox**

When an agent changes a memory file inside a sandbox that you host, something has to carry that change back to the memory store, just as something had to download the store beforehand. In Claude Managed Agents (beta), Anthropic's infrastructure handles this only for cloud environments. Self-hosting moves the download and the sync to your side, into the worker. Two kinds of worker qualify: `EnvironmentWorker` from the Go, Python, or TypeScript SDK, and the `ant` CLI at 1.33.0 or a later version.